**`PATH` and provider variables in a background session**

`PATH` in a Claude Code background session is the `PATH` of the shell you dispatched it from, so the commands it runs find the same tools your terminal does. A background session is a conversation that keeps running with no terminal attached, managed in agent view (research preview). It also keeps three other things from that shell: the cloud provider selection, such as `CLAUDE_CODE_USE_BEDROCK` or `CLAUDE_CODE_USE_VERTEX`, the `ANTHROPIC_DEFAULT_*_MODEL` aliases, and any `CLAUDE_CODE_EXTRA_BODY` override you exported there.